Usage credits on a Claude Team plan relate to usage that goes beyond the limits of a seat. When usage credits are enabled for the organization, its bill may include charges for that usage beyond seat limits, in addition to the charges for the seats themselves. These extra charges are conditional: they depend on usage credits being turned on.